A repository that has been connected but never had a session started in it is not accessed by Claude. What opens a repository to Claude is beginning a session there, and the access covers that repository only. This is the data access rule for remote Claude Code, and it means that linking additional repositories does not by itself lead Claude to read them.